**Q: We're planning our sync job for Claude API eligibility lists. Is each version a delta I have to merge onto the previous one, and can a version be edited after I've read it?**

Neither applies. Every version of an eligibility list in the Claude API is complete by itself, so there is nothing to merge with earlier versions. Each version is also a single file, and it never changes. A version ID (`elst_...`) therefore always refers to the same content.

What a version holds is the set of organizations that Anthropic has determined meet the definition in one of its policies. The beta Get Eligibility List endpoint, `GET /v1/user_profiles/eligibility_lists/{eligibility_list_id}`, reads one version, and it is open only to platforms that Anthropic has approved for this.